Marisol works days as a paralegal and studies for the bar at night. She has little time, and she keeps getting the same kinds of questions wrong without seeing the thread that connects them. She wants practice aimed at her gaps instead of a random question bank.

The `bar-prep-questions` skill in the law-student plugin, part of Anthropic's claude-for-legal repository on GitHub, is built for this. It generates bar prep questions in MBE or essay form, the MBE being one of the three parts of the traditional Uniform Bar Exam. The questions target the student's weak subjects and bar jurisdiction. The skill also tracks misses and comes back to the patterns in them. It is meant for requests such as "bar prep", "MBE questions", "practice essay" or "test me for the bar", so Marisol can ask in those words.